A Managed Agents session budget and a workspace spend limit are backstops on Claude Platform. The session budget is a hard dollar stop, and the workspace spend limit is the final backstop on the whole workspace. Both cap the damage from overspending, but neither saves per-task money. Task budgets (beta, streaming required, not on every current Claude model) are the budget control that does, because the model sees the budget and paces itself.